Two questions come up when reviewing a customized session in the Claude Managed Agents beta: what configuration is in effect, and what stored agent lies underneath it? The create response answers both. For a session started through `agent_with_overrides`, the form that replaces parts of an agent's setup for one session, the effective post-override settings are returned in the response's `agent` object. That object's `id` and `version` are not affected by the overrides and still point to the base agent, which makes the session traceable to it.